Receiving thinking titles in reasoning blocks from the Claude Messages API takes three things: a streamed response, the beta header `thinking-display-titles-2026-12-01`, and `display` set to `"titles"` in the `thinking` field. Code should allow for varying counts, since a reasoning block may contain several titles, one, or none. A progress update block under this setting never carries more than a single title.